**My config already says which Claude model I'm calling. Why not copy that into each hill-climbing result row?**

Take `model` from the API response instead. When you hill-climb a Claude app on an eval, each row of `results.jsonl` is priced individually: `cost_usd` comes from that row's `model` × `usage`, with `judge_model` × `judge_usage` added whenever the row has them.

Because the rate is chosen by the model name on the row, that name has to be the one the response reported. Recording it this way means that swapping models between rounds cannot leave a stale rate attached to the new results. The `model`, `usage`, transcript and grade should all come from the same model call.